An `anthropic_external_key`, the Anthropic Terraform provider's resource for an encryption key, becomes a lasting part of a workspace once attached. The key can't be detached from the workspace or replaced there, and the resource's `provider_config` can no longer change after any workspace uses it. Grant Anthropic access to the key before attaching it. If you later need a different key, create a new workspace with that key.